Aisha looks after a community center's website, written in JavaScript with no framework. She wants a video call to appear inside one box on the page and needs the smallest starting code.

The vanilla JS quick start in the partner-built Zoom plugin's `ui-toolkit/web` skill (anthropics/knowledge-work-plugins repository) shows how with the Zoom Video SDK UI Toolkit, a prebuilt video interface. It imports the library and its stylesheet, finds a DOM container element, and starts the session with `joinSession`:

```javascript
import uitoolkit from "@zoom/videosdk-zoom-ui-toolkit";
import "@zoom/videosdk-ui-toolkit/dist/videosdk-zoom-ui-toolkit.css";

const container = document.getElementById("sessionContainer");

const config = {
  videoSDKJWT: "your_jwt_token",
  sessionName: "my-session",
  userName: "John Doe",
  sessionPasscode: "",
  features: ["video", "audio", "share", "chat", "users", "settings"],
};

uitoolkit.joinSession(container, config);
```

The two import paths differ in the skill's example: the library comes from `@zoom/videosdk-zoom-ui-toolkit`, while the stylesheet path begins with `@zoom/videosdk-ui-toolkit`. The token must be generated on Aisha's server.